**One agent product, several client companies**

A vendor sells a contract-drafting assistant to three companies and wants each one's agents and sessions kept separate. Its first idea is a shared server with a customer label on every record.

In self-hosted Claude Managed Agents, the unit of separation is the deployment, since each one serves one tenant at one trust level. To keep tenants apart, give each tenant its own deployment with its own:

- database
- server API key
- workers, the programs that run the agent's shell and file tools

The vendor therefore runs three deployments.

The same setup applies to workloads at different trust levels. Examples are trusted and untrusted code, or workers that reach systems that only some callers may use. If one client's agents run both vetted internal scripts and code uploaded by outsiders, each of those levels gets its own deployment, set up as for a tenant.